Getting the shared protocol code and the browser inspector working together end-to-end is an end-of-Q2 goal for the Model Context Protocol community's Inspector V2 Working Group. Merging alone does not meet the goal; the charter requires both the merge and working end-to-end operation with the Web UI. The shared code in question is Inspector Core, which supplies common MCP interfaces to all Inspector front-ends, and its destination is the `v2/main` branch in `modelcontextprotocol/inspector`.